**Q: Does changing the model list from our bootstrap server still need a restart? It did when we first deployed Claude Desktop.**

Before Claude Desktop 20.12914.0 it did. In 20.12914.0 or later, these changes in the response from your bootstrap server (the endpoint that supplies per-user configuration) need no restart:

- A change to `inferenceModels`
- Setting `artifactsDesignEnabled` or `artifactsSlidesEnabled` to `false`
- Adding a folder to `allowedWorkspaceFolders` without `isDefaultSelected` and without the `mode` `ro`
- Making a folder writable
- Removing `allowedWorkspaceFolders`

If the response also changes a setting that needs a restart, the changed model list and the changes to the folders wait for that restart. Removing a single folder from the list or making one read-only isn't in this group: the app asks for a restart.